Ines teaches a night course in Python and wants one worked example showing a model that decides for itself which helper to call, first with toy arithmetic and later with real documents. Her own draft was a tangle of if-statements guessing what a student's question needed.

The Claude Cookbook has a notebook for this, titled "ReAct agent" and published on March 2, 2024. It builds ReAct agents with LlamaIndex in Python, with Claude as the language model, for tool-based reasoning and action workflows. A ReAct agent alternates between reasoning and calling a tool. The notebook has two parts that match her lesson plan: an agent over simple calculator functions (multiply and add), and an agent over QueryEngine tools, which are retrieval-augmented generation (RAG) engines built on the Uber and Lyft 10-K filings.